# Troubleshooting: the remote machine refuses your Claude Desktop SSH login

**Symptom.** An SSH session in Claude Desktop doesn't connect, and Desktop shows one of four messages. All four mean that the remote machine refused your login.

**`SSH key not accepted` or `Check your username and SSH key for <host>`**

Make the connection's settings match what you type in a terminal. To reach them, open the environment selector, hover over the connection in the **SSH** or **Other machines** list, click the gear icon, and choose **Edit connection…** when it is offered. Then set two fields:

- **SSH host** takes whatever you type after `ssh`, either `user@hostname` or a name from `~/.ssh/config`.
- **SSH key (optional)** takes the key file that you pass with `-i`, if you pass one.

**`Password or code not accepted` or `Sign in to <host> again`**

Sign in again.

**The login is still refused**

The remote machine's administrator needs three things from you: your username, the output of `ssh -v` for this connection, and the fingerprint of any key that you sign in with. Print the fingerprint in a terminal on your own computer:

```bash
ssh-keygen -l -f ~/.ssh/id_ed25519.pub
```

The path `~/.ssh/id_ed25519.pub` is an example, so substitute your own key file. On Windows, collect the `ssh -v` output in PowerShell, because the `ssh` in Git Bash or WSL isn't the one that Desktop uses.